# Prompt review: two Claude Tag requests for charts

These notes review two Slack messages drafted for Claude Tag, the assistant that responds to `@Claude` and answers data questions with charts in the thread.

## Draft 1: a morning report

```text
@Claude every morning at 8, post yesterday's key metrics.
```

The schedule and the content are clear, but the draft says nothing about what the post should look like. A recurring report stays scannable when the prompt names its format; otherwise it is left to grow each day. The revision fixes the format at a chart plus two lines:

```text
@Claude every morning at 8, post yesterday's key metrics as a chart with a two-line summary of anything unusual.
```

The author asked whether the team would be stuck with the report once it was scheduled. It would not be, because scheduled work in Claude Tag can be listed or cancelled later.

## Draft 2: triage channel activity

```text
@Claude chart the volume of requests in this channel by week, and how long each waited for a first reply.
```

No change is needed. The message asks for weekly request volume and time to first reply, and Claude Tag can chart both from the channel's Slack history alone.

The author considered adding several more breakdowns to this message in case teammates wanted them. Those additions can wait. Once the chart is posted, any person in the thread can ask Claude for another cut of the same data.